# How a Claude Tag session waits for compute

When someone mentions Claude in Slack through Claude Tag, the work runs in a session, and the session needs compute from an environment that is either Anthropic-hosted or self-hosted. Creating the session and getting compute for it are separate steps. In the gap between them, Claude may post this in the thread:

> Still waiting for available capacity — your request is queued and will start automatically. Replies in this thread are picked up automatically.

The message reports that the session exists and has nothing to run on yet. The reason depends on who hosts the environment.

On an Anthropic-hosted environment, either capacity is temporarily busy or the session is taking longer than usual to start. Nobody needs to act, because the session normally starts by itself. In the case where it never does, Claude posts a "Session failed to start" message instead.

On a self-hosted environment, sessions sit in the environment's queue until a runner claims them. The notice means that no runner has claimed this one, so the admin's job is to find out why. The queued session begins once a runner picks it up.

In both cases, a user with more to say should write it in the existing thread. Opening a new thread only places a second session in line behind the first.

The failure that can follow a wait on an Anthropic-hosted environment reads "Session failed to start: the session container never connected — please try again". It means the session's compute container didn't come up in time. The condition is transient, and mentioning Claude in the same thread retries the start.